**Q: What does "complex re-prediction" mean in binder-gauntlet, and which predictors am I meant to use for it?**

It is step 3 of binder-gauntlet, from Anthropic's life-sciences repository, and it runs on GPU. A structure predictor refolds each designed candidate as a two-chain complex with the target, over *N* seeds. The inputs are `sequences/<batch>.fasta`, the target sequence and, for predictors that use one, its alignment. Models and confidence files go under `predictions/<predictor>/<batch>/`, with one run per predictor per batch.

Use two or three predictors that see the problem differently, chosen from whichever of ESMFold2, Protenix, AlphaFold2-multimer (through ColabFold), Boltz-2 and Chai-1 you have installed. Keep one more back for step 6, the final pass.